**Comparing memory import in Claude's new and legacy memory experiences**

Claude has an improved experience for memory from chats on every plan: Free, Pro, Max, Ultra, Team, and Enterprise. A small number of users on these plans still have the legacy experience, and importing from another AI provider differs in a few places.

| | New experience | Legacy experience |
|---|---|---|
| Start from Settings | Settings > Your Claude, select "Import" | Settings > Your Claude, find the Memory section, select "Import" |
| Older Settings layout | Settings > Memory | Settings > Capabilities |
| "Add to memory" stores | Individual memory entries | Individual memory edits |
| Where to review | The memory panel | "Manage edits" |
| Updated memory visible | Shortly after the import completes | Within 24 hours |
| Enterprise plans | Imports available | Imports not currently available |

Legacy users have a second way to begin: on the home screen, they click "Get started" on the "Import memory to Claude" card.

Other parts match across both versions. The import flow displays Anthropic's recommended export prompt, meant for the previous AI service, next to a text box for pasting the results. After the import, the "See what Claude learned about you" button opens a new conversation using the prompt "I updated my memory. What did you learn about me?" Imports are experimental in both versions, so imported memories may not always be incorporated successfully.